A marine-forecast writer for sailing clubs was tested carefully: same model, same requests, same order, one reasoning depth finished before the next began. Even so, the usage figures show one pass reading far more input from cache than the other, and that pass looks cheaper in total. The developer wonders whether to trust the totals.

In a Claude API effort sweep, where only `output_config.effort` varies, stable ordering is meant to make cache reads comparable across settings. When the cache meters still differ materially, two steps follow. First, she states the discrepancy in her report so that nobody takes the totals as a clean comparison. Second, she gives more weight to output-side cost when judging the levels. Effort scales thinking and tool-call depth, while the uneven cache reads skew the input side of the bill.